**I always tell Claude "I do the approving and merging" in my Slack requests, so it can't merge anything, correct?**

Not by itself. In Claude Tag, that sentence is an instruction, and Claude can lose track of an instruction. It states your intent without controlling what happens on GitHub. To block merges, turn on GitHub branch protection rules that restrict who can merge. Claude is subject to those rules like anyone else, so they are the real enforcement.

Keep writing "I do the approving and merging" into the task, since that is still recommended. Use both: the wording so Claude knows what you want, and the branch protection rule so the restriction holds even if the wording gets lost.